Switching how Claude loads connected services takes a few moves within an open chat. The menu opens either by typing "/" or by clicking the "+" button in the chat's lower left corner. From there, mousing over "Connectors" leads to the entry named "Tool access," which lists three modes to select from: Auto, Always available, and On demand. Whichever mode is picked holds for that one conversation, and the user can pick a different one whenever needed.